**Argo CD automated sync during a key replacement**

Automated sync in Argo CD, or in a similar tool that manages your deployment, can undo your changes and restart what you stop. Turn it off before you replace the server API key of self-hosted Claude Managed Agents on Kubernetes. Keep it off until two conditions hold: everything is running again, and the tool's own source matches what you deployed.